The founder of a warehouse automation startup asks for a prospect briefing and wonders whether it is worth explaining what his company actually sells.

It changes the result. In the Sales/BD (business development) template of the S&P Global plugin's tear-sheet skill, the Conversation Starters section provides suggested opening questions, and how they are framed depends on what the user has said. If the user described the product or service they are selling, Claude is told to tailor the starters so they connect the prospect's priorities to that offering. If not, the starters stay grounded in the prospect's strategic themes but are generic in solution framing.

Either way, each question references a specific strategic priority of the prospect. By describing his automation product in the request, the founder supplies the other half of the connection.